# Update checklist for Claude Desktop on 3P: connector changes by version

Review these items before moving devices that use managed MCP servers, the connectors your organization deploys, past each version.

**19.56994.0: notify owners of scheduled tasks.** From this version, a scheduled task that runs on its own exchanges no files with a server until its user approves, with separate approvals for sending and for saving. Files inside a tool's result are exempt. Existing tasks follow the rule, so send the notice before updating.

**20.10192.0: explain approvals during a run.** A user at the computer can allow files within a scheduled run, regardless of `mcpScheduledTaskApprovalLifetimeDays`. Once the user allows a tool call that sends or returns a file, Claude asks about that file unless the approval prompt already displayed it. If five minutes pass with no answer, the file is not exchanged.

**20.10192.0: review `allowedEgressHosts`.** An MCP App, the interactive widget that some connectors return, can embed public websites such as a map or a video player when it comes from a remote managed server. The widget has to name the host in full, and a non-object entry in `allowedEgressHosts` has to cover it; nothing is embedded while the key is unset. HIPAA-ready organizations on the Enterprise Admin Console don't get this feature. Claude's shell commands and Web Fetch can reach each host you add.

**20.12914.0: decide on Always allow.** When a widget sends Claude a message in a chat or task, the prompt includes **Always allow**, as in Code sessions. Claude then follows that widget's messages with no click across all open chats, tasks, and Code sessions, and an **Always allow** given in a Code session before the update extends to chats and tasks. Set `mcpPersistentAlwaysAllowEnabled` or `mcpWriteToolsAlwaysAllowEnabled` to `false` to remove the choice.